**Only some of our endpoints use thinking. Can the others skip the migration review?**

*On Claude Opus 4.8 we request thinking for two routes out of ten. I figured the other eight would return plain text on Claude Opus 5.6 as well.*

Review all ten. Your reasoning holds for Claude Opus 4.8, 4.7, 4.6, 4.5 and 4.1, where thinking is off unless the request asks for it. Claude Opus 5.6 has thinking on for every request, including a Messages API call with no `thinking` field.

As a result, a response on any of those eight routes can open with `thinking` blocks, the content blocks for the model's thinking, ahead of the `text` blocks. Confirm that each route picks content blocks by `type` and has room for thinking in `max_tokens`.